Connecting a bucket, attaching a key if there is one, and enabling safeguards workspace by workspace are Claude Console tasks for an Organization Admin. The Amazon S3 bucket, a key, and Anthropic's access come from a setup file that the Claude Console provides and a cloud admin runs. After setup, Safety Cases go to the organization's reviewers. Together these people staff Enterprise Frontier Safeguards, which is in beta on Claude Platform on AWS.